`/legal-clinic:build-guide`, the skill that helps a supervising attorney author a practice-area guide in the legal-clinic plugin of Anthropic's claude-for-legal repository, gives Claude a strict rule for the writing step: "Fill every section from the supervisor's answers. Leave a section empty only if the supervisor said so — do not invent content." The material in the guide is therefore meant to come from the interview, and a blank part is allowed only when the supervisor asked for one.